**`skill_id`, `message_batch_id` and other named IDs in delete responses (PHP)**

`skill_id` and `message_batch_id` are examples of resource-named ID fields, identifiers named after the kind of resource they refer to. The Anthropic PHP SDK added such fields to delete responses in version 1.21.0 (2026-12-14) and deprecated the `id` field of those responses. Version 1.23.0 (2026-12-18) applied the same change to Claude Tag delete responses, and version 1.24.0 (2026-12-21) extended it to more delete responses.